**`updateAICompanionUI()`: showing AI Companion status on Android**

`updateAICompanionUI()` is a Java example from the meeting-sdk reference of the Zoom plugin for Claude (`anthropics/knowledge-work-plugins`). It displays the status of AI Companion, Zoom's in-meeting AI features, in a meeting embedded with the Zoom Meeting SDK. When `isAICompanionEnabled()` on the `InMeetingAICompanionController` returns true, the AI indicator becomes `View.VISIBLE`, and a summary badge also appears if Smart Summary is available. Otherwise the indicator is set to `View.GONE`.

```java
// Android: Show UI indicator based on AI Companion status
public void updateAICompanionUI() {
    InMeetingAICompanionController aiController = getAIController();
    
    if (aiController.isAICompanionEnabled()) {
        aiIndicator.setVisibility(View.VISIBLE);
        
        if (aiController.isFeatureAvailable(AICompanionFeature.SMART_SUMMARY)) {
            summaryBadge.setVisibility(View.VISIBLE);
        }
    } else {
        aiIndicator.setVisibility(View.GONE);
    }
}
```